**I never enabled LocalDNS on AKS, so it can't be why my `gateway`-mode sandboxes won't start, right?**

It can. LocalDNS is a DNS proxy on each node, and AKS might enable it automatically. A self-hosted Claude Managed Agents sandbox that reaches it won't start in `closed` or `gateway` egress mode, so disable it in every pool able to run sandboxes or the egress gateway.

Save Microsoft's LocalDNS configuration template as `localdns.json` and change the top-level `mode` to `Disabled`. New pools take `--localdns-config ./localdns.json` on `az aks nodepool add`. For an existing pool where LocalDNS is on:

```bash
az aks nodepool update --resource-group my-group --cluster-name my-cluster --name mypool \
  --localdns-config ./localdns.json
```

This update reimages the nodes. Running commands stop, while `/workspace` files survive.